`user_profile_id` is the request body field that holds a user profile ID, the identifier of your end customer, when you call Claude on Amazon Bedrock. On the requests that can carry such an ID, Amazon Bedrock rejects a malformed one with a `400`. The absence of that error isn't a match check: a successful response doesn't confirm that the ID belongs to one of your user profiles.